**Fetching a skill version from a shell with an Anthropic API key**

With three shell variables set, `SKILL_ID` for the skill, `VERSION` for the version and `ANTHROPIC_API_KEY` for the key, one command retrieves a skill version directly from the Claude API:

```bash
curl https://api.anthropic.com/v1/skills/$SKILL_ID/versions/$VERSION \
    -H 'anthropic-version: 2026-10-21' \
    -H "Authorization: Bearer $ANTHROPIC_API_KEY"
```

Authentication travels in the `Authorization: Bearer` header. The GET operation that this command invokes is the beta Skills API's Get Skill Version.